**Blocked at domain proof by a notice such as 20 domain names**

An organization that already has 20 domain names may be told so while proving the domain of a Linked billing app (Claude Platform OAuth, beta). That notice is one example of a message that can appear where the DNS record should be. Whatever it says, there is no going further until it's resolved. Anthropic support is the contact for help when the Claude Console's **Prove your domain** dialog box stops this way.